**I've ruled out incognito chats, Research runs, untagged chats and untagged projects. What else could be feeding the `null` rows in my chat tag report?**

Three other kinds of usage get a `null` `tags.claude_apps` value (the chat and session tag) in the beta Usage and Cost Analytics API:

- Usage from apps where members can't set tags at all.
- Some usage in a chat or session that does have a tag, because the app didn't send the tag along with that usage.
- Usage that occurred in a project but has no project recorded.

All three are expected, even if your organization requires the tag, so finding cost with no value doesn't by itself mean that a member skipped tagging.